**First I got one human-review error attaching our bucket, fixed it, then got `approval_required`. How many of these are there?**

Three Admin API error codes on an Enterprise Frontier Safeguards (EFS, in beta) bucket attach can involve Anthropic Human Review, which is always off under EFS. The code appears in `error.details.error_code`, and each one has its own fix:

- `human_review_on_with_external_storage`: set `human_review` to type `disabled` inside `inference_data_privacy`, in the same request as the attach.
- `approval_required`: get Anthropic's approval to turn Anthropic Human Review off.
- `workspace_policy_violation`: your organization's policy refuses the request, for example because it requires Anthropic Human Review. Change the policy first.

Your current error, `approval_required`, is resolved by getting that approval from Anthropic. A request that fails with any of these codes changes nothing unless its `message` lists changes that were saved.